**Programmatic tool calling replaces round trips with a script**

With programmatic tool calling, Claude writes a script that composes several tool calls, and the Claude API runs that script in the code execution container, the server-side environment where Claude's code executes. The contrast is with standard tool use, in which each call makes its own round trip through Claude's context. A job that needs a search, three lookups and a comparison can be expressed as a single piece of code that performs those calls.